Because her loop only looks at what Claude says, Hannah's checklist view never learns which identifier belongs to which step. A task tracker on the TypeScript Claude Agent SDK handles two message types from `query()`. Assistant messages hold the `tool_use` blocks, such as `TaskCreate` and `TaskUpdate` calls. User messages with array content hold the `tool_result` blocks, which are read together with `message.tool_use_result`, the structured output containing a new task's ID.

```typescript
for await (const message of query({
  prompt,
  options: { maxTurns: 20, permissionMode: "acceptEdits", env: { ...process.env, CLAUDE_CODE_ENABLE_TODO_TOOLS: "1" } },
})) {
  if (message.type === "assistant") {
    for (const block of message.message.content) {
      if (block.type === "tool_use") handleToolUse(block);
    }
  }
  if (message.type === "user" && Array.isArray(message.message.content)) {
    for (const block of message.message.content) {
      if (block.type === "tool_result") handleToolResult(block, message.tool_use_result);
    }
  }
}
```

Both handlers are her own functions. The `env` entry opts in models that lack the Task tools by default. It replaces the subprocess environment, so she spreads `...process.env`. She wraps the loop in `try`/`catch`.